Screenwriters on a long-running soap opera wanted a continuity checker that could read years of scripts at once. In early August 2025, the developer was feeding Claude Sonnet 4 a few episodes at a time and stitching the notes together, which missed contradictions between distant seasons.

The context window is the amount of text, counted in tokens, that a model can work with in a request. On August 12, 2025, Anthropic launched beta support for a 1M token context window in Claude Sonnet 4, on the Claude API and Amazon Bedrock. That let the checker send far more script in one request on either platform. On August 26, 2025, Anthropic increased the rate limits on the 1M token context window for Claude Sonnet 4; that increase was announced for the Claude API.